# Questions and Answers on the Limits of `trade-study-report`

`trade-study-report` is a skill in the Claude for Manufacturing plugin that turns a matrix of weighted criteria and scored design options into a ranking and a decision memo.

**Does the skill choose the design?**
No. It only recommends. The memo is a draft for an engineer to review, sign and defend in the design review. The plant is not committed to any design choice by it, and no system of record is updated.

**Whose name goes on an approval?**
Claude is told to ask for the name and never to lift it from the account. Two related rules say that memory blocks go where the plant's memory lives, and that a record handed to another skill is saved and summarised instead of being pasted as raw YAML.

**Will it restyle the memo?**
Never, because the memo is a controlled document that follows the plant's trade study template. With no template on file, it uses a plain neutral format and states that the template is missing. The house artifact style is reserved for a separate internal comparison view used in review.

**Will it fix a matrix whose weights add to something other than 100?**
It reports the problem and does not normalize silently. An unscored cell is likewise reported as a gap, with no score imputed.

**Which part matters most?**
By the skill's own account, the sensitivity analysis, which varies the weights to see whether the winner changes. It also calls this the part most often skipped. Weights are subjective, so a recommendation lacking this check hides how much they mattered.